**Q: What outcomes should my handler expect when it sends `user.interrupt` to a Claude Managed Agents thread that isn't running?**

Three cases matter in Claude Managed Agents (beta), and the thread's state decides which you get:

- **Child thread idle with `end_turn` or `budget_reached`:** nothing happens, because the interrupt is a no-op.
- **Terminated thread:** the request returns a 400 error.
- **Subagent thread blocked on `requires_action`:** each pending tool call is closed with an error tool result reading "Tool execution was interrupted before completion. Please retry." The thread then emits `session.thread_status_idle` again, this time with `stop_reason: end_turn`.

In the third case the idle event is emitted directly. The model is not sampled, so the subagent generates nothing as part of the interrupt.